**Questions and answers: HubSpot onboarding in the Small Business plugin**

These answers describe what the smb-onboard skill in Anthropic's Small Business plugin tells Claude to do when HubSpot is the owner's CRM and `lead-triage` is the prove-value recipe, the demonstration run that ranks open leads.

**How is the portal checked before the recipe?**
Claude makes a single `search_crm_objects` call with limit 1 and reads `total` to get the number of contacts.

**What happens when there are no contacts?**
Claude states in one line that the recipe would rank an empty list, then offers `manage_onboarding` (action `SET_GOAL`), which starts HubSpot's own setup. The recipe runs only after contacts exist, or on a pasted lead list if the owner prefers that.

**Does `onboarded: false` mean the portal is not ready?**
It does not. The `onboarded` flag comes from `get_user_details` and merely hints at the state of HubSpot's guided setup. According to the checklist, a portal holding hundreds of contacts can still report `onboarded: false`, so the contact count is the test.

**Where is the connection recorded?**
It goes in the Connected tools field of the `## Business context` owner profile, a comma-separated list of active connectors. Entries use product names: the checklist's example is "Trello", never "small-business:trello".

**What else does that profile hold?**
It has fifteen fields in all. Business, Size (people including the owner) and three Top headaches precede Connected tools. The locale fields follow: Country as an ISO 3166 two-letter code, Currency as the ISO 4217 invoicing code, and Financial year end as a day and month. The remaining fields are Weekly cadence (trigger phrase and day), Website, Brand colors, Logo, Output preference, Notion destination, Canva brand kit, and Onboarded, a YYYY-MM-DD date.